# Artifact publishing in Claude Code cloud scheduled tasks

A cloud scheduled task in Claude Code (formerly a routine, in research preview) can publish an artifact, a page that others can open once it is shared. Whether Claude asks first depends on the run's permission mode and, in Accept edits mode, on what started the run.

## Auto mode

In auto mode, a classifier model allows or blocks actions that would otherwise wait for approval. Once it allows a publish, Claude proceeds without asking. Some publishes still prompt, such as one matching an ask rule. New artifacts start private until you share them. The Accept edits rules below don't apply in auto mode.

## Accept edits mode

For a run started by the task's schedule or **Run now**, Claude can publish a new, private artifact without asking. If the publish declares runtime capabilities, such as connector calls or file downloads, Claude either asks first or can't add them.

Republishing an existing artifact without a prompt in those runs requires all seven conditions:

1. You can edit it, and it belongs to your own organization.
2. You own it, if the publish carries more than the page, such as supporting files.
3. It isn't shared publicly.
4. If it is shared with specific people or your organization, viewers don't automatically see each new version.
5. The publish doesn't force over a newer version.
6. The publish declares no runtime capabilities.
7. The existing page holds no grant reaching beyond the page, such as connector calls.

In every other case, including runs that an API or GitHub trigger starts, Claude either asks first or can't make the change.